Anyone who wants Claude connected directly to Gainsight CS can find that connection in the Claude marketplace. The entry describes itself with the line "Query, write back and automate with real-time CS data," which covers reading customer data, sending changes back to Gainsight and automating work. Its name is Gainsight (CS), and its address is claude.com/marketplace/plugins/gainsight-cs.